Preparing sellers for customer conversations is the purpose of two tools that World Wide Technology's business teams made with Claude. Sales engineers came to meetings already briefed by the first, a research tool called market scan, Anthropic's case study reports. The second is a pre-sales application that business users mostly built themselves. Its wider effect was still a forecast in the case study: as it spreads to more of WWT, more sellers are expected to have a new way of engaging customers.